**MCP tool search auto mode in Claude Code**

MCP tool search auto mode became the default for all users in Claude Code 2.1.7, released January 14, 2026. When the descriptions of MCP (Model Context Protocol) tools exceeded 10% of the context window, the mode deferred them automatically. They were then discovered through the MCPSearch tool instead of being loaded upfront, which reduced context usage for users with many MCP tools configured. Users could disable the behavior by adding `MCPSearch` to `disallowedTools` in their settings.